A literary-translation agent works through a novel chapter by chapter on Claude Fable 5.1. Fearing a large bill, its developer shrinks the conversation into a summary after every chapter, a step known as compaction.

The fear deserves a check against cache prices. A prompt cache read on Claude Fable 5.1 costs $0.25 USD per million tokens, which is 2.5 percent of that model's input price. At that rate, reading 100,000 cached tokens costs $0.025. The figure belongs to Claude Fable 5.1; cache read prices differ by model.

With reads priced this way, compacting early to save money can be the wrong trade-off between cost and intelligence. The developer should experiment with later compaction points, for example after several chapters instead of one, and compare translation quality and spending. The history has to stay append-only between those points, since summarizing older turns in place invalidates the cache from the change onward.